The Mapbox connector, which connects Claude to Mapbox's location infrastructure, lists its tools on its Claude marketplace page. The list includes `area_tool`, `bbox_tool`, `bearing_tool`, `buffer_tool`, `centroid_tool`, `convex_tool`, `destination_tool`, `difference_tool`, `distance_tool`, `intersect_tool`, `length_tool`, `midpoint_tool`, `nearest_point_tool` and `nearest_point_on_line_tool`. Two further entries on the same list are `feedback_tool` and `list_public_tokens_tool`.